**Timeline: a DMCA counter-notice from draft to follow-up in `/ip-legal:takedown --counter`**

The takedown skill belongs to the ip-legal plugin in Anthropic's claude-for-legal repository. Its `--counter` mode drafts a counter-notice under 17 U.S.C. §512(g)(3), the document a subscriber sends to a service provider to have content put back up after a copyright takedown. The end of the workflow runs in this order.

**1. Review in chat.** The skill tells Claude to present the counter-notice as plain text so it can be reviewed before anything is committed.

**2. Closing note for the reviewer.** A note appears in chat only. It reads:

> This is a draft counter-notice for attorney review, not a counter ready to send. Sending it is a sworn statement and consents to federal court jurisdiction in the claimant's district. A licensed attorney reviews before submission. Do not send this unreviewed.

**3. The primary file.** The counter-notice content, prepared for the service provider's counter-notice intake, goes to:

```
<matter-folder>/takedown/<slug>/counter-notice-v<N>.md
```

**4. Submission by the user.** The skill drafts and does nothing more at this point. The user submits through the service provider's designated channel. The skill notes which intake path is expected, but it does not choose the provider's form for the user and does not auto-submit.

**5. The post-submission record.** Once the counter-notice has been submitted, Claude is told to write:

```
<matter-folder>/takedown/<slug>/counter-submission.md
```

That record lists the service provider, the date submitted, the confirmation ID and the calendared end date of the 10–14 business-day watch window. It also sets a watch for a suit filing in the claimant's district and holds two plans, one for the content being restored and one for a suit being filed.